"Identify errors" opens the four-step process of fine-tuning Claude, that is, training it on a custom dataset, for legal summarization. The work in this step is collecting instances where Claude's summaries are inadequate. Examples of inadequacy include missing critical legal details, misunderstanding context, and using inappropriate legal terminology. The instances gathered here feed the next step, in which a dataset is curated. Fine-tuning is currently only available through Amazon Bedrock.